# Ticket to the DNS team: TXT record for our Linked billing app

**What we need.** Please add a TXT record for `example.com`. The Claude Console generated it so we can prove that we control the domain before publishing our Linked billing app, part of Claude Platform OAuth (beta). We'll send you the record from the **Prove your domain** dialog box.

**Why the parent domain.** Our product runs on `app.example.com` and our OAuth redirect URI is on `auth.example.com`. Proof extends to a domain and its subdomains, never to siblings, so a homepage on `app.example.com` would leave the redirect URI uncovered. We set the homepage on `example.com`, which covers both. Once proven, the domain stays proven.

**Deadline.** The record is good for 30 days, counted from the first time the Console displayed it. A DNS change can need up to 48 hours to take effect, so please leave room for that.

**What happens on our side.**

* If **Check** leaves the domain at **Not proven**, we close the dialog box and start publishing again later. The Console hands out the same record until it expires, so you won't need to replace anything.
* If **Check** says the record has expired, we click **Get a new record** and send you the new one to add.
* If the dialog box shows a message where the record should be, we can't continue until it's resolved. One such message says that the organization already has 20 domain names. We'd take that to Anthropic support for help and put this ticket on hold.

**Done when.** The domain reads **Proven** in the Console and we can click **Continue**.